# Reference: what a late result may contain, and when it stops

For async tools on the Claude API, a *running result* (`"status": "running"`) opens an async call to a custom tool, *late results* follow it, and a *final result* closes it. A supporting model and a wait tool entry in `tools` are required.

**Content.** Running and late results obey the usual `tool_result` content rules with one difference: `tool_reference` blocks are not allowed in them. A tool that returns such blocks is allowed to finish, and the blocks go in a single final result that is also the call's first result.

**Count.** Each message has room for one result per call. Several pending late outputs are combined into one block, text outputs separated by a line break, and the block takes the `status` of the most recent. The call's first running result is never combined with a late output.

**Placement.** Following a response with tool calls, the late result rides in the message that answers them. A wait call is one such case:

```json
{
  "role": "user",
  "content": [
    { "type": "tool_result", "tool_use_id": "toolu_02", "content": "A result arrived." },
    { "type": "tool_result", "tool_use_id": "toolu_01", "content": "227 passed, 1 failed: test_login" }
  ]
}
```

Here `toolu_02` is the wait call and `toolu_01` the test run. Different handling applies when the response has a server tool call or an MCP connector call still lacking a result.

**End.** The second block above is final, so nothing further is sent for `toolu_01`, and stray output from the test runner is dropped. The call and its first result still stay in `messages` for as long as this later result does.